**True or false: five claims about Claude Managed Agents (beta) in the PHP SDK**

**"The token for an MCP server is part of the agent definition."** False. An agent, the persistent object that holds model and tools, records an MCP server's name and URL and nothing about auth. Credentials are kept in a vault, and every session lists in `vaultIDs` the vault or vaults holding credentials for those server URLs.

**"Archiving an environment cuts off the sessions running in it."** False. After `$client->beta->environments->archive($environment->id)`, the environment is read-only and its existing sessions carry on. The stricter call is `$client->beta->environments->delete($environment->id)`, which works only when no session references the environment.

**"Every entry in a session's resource list has an `id`."** False. A resource of type `memory_store` has none, so test the type before touching the ID:

```php
foreach ($client->beta->sessions->resources->list($session->id)->data as $entry) {
    if ($entry->type === 'memory_store') continue;
    echo "{$entry->id} {$entry->type}\n";
}
```

**"All session resource methods start with the session ID."** False. It holds for `add()` and `list()`. Detaching reverses the order: the `sesrsc_` resource ID that `add` returned comes first, and the session follows as a named argument.

```php
$client->beta->sessions->resources->delete($resource->id, sessionID: $session->id);
```

**"One SDK call both checks a webhook's signature and parses the event."** True. Give `unwrap` the raw body and the request headers:

```php
$event = $client->beta->webhooks->unwrap(file_get_contents('php://input'), getallheaders());
```

The signature is validated against `ANTHROPIC_WEBHOOK_SIGNING_KEY`. You get back the typed event, or the call throws `Anthropic\Core\Exceptions\WebhookException`.